The bundle target resource, `anthropic_beta_claude_tag_bundle_target`, attaches a Claude Tag Bundle, and its destruction detaches that Bundle. When Terraform stops managing a Slack channel, each such resource whose attachment should survive is replaced with its own `removed` block:

```hcl
removed {
  from = anthropic_beta_claude_tag_bundle_target.incidents

  lifecycle {
    destroy = false
  }
}
```

The channel's resource gets a separate `removed` block. Anthropic's Terraform provider supplies the bundle target resource, and the Claude Tag API that it calls is a beta for Claude Enterprise organizations only.